A build engineer named Tunde wrote a script that answers Claude Code's approval prompts for him. After an update, some prompts reach him anyway, and a scripted run refuses an action that the script used to approve.

His script is a `PermissionRequest` hook, and Claude Code 2.1.361 (January 6, 2027) narrowed what such hooks answer. The release changed them to answer only for ask rules and `PreToolUse` hooks that come from the hook's own settings level or below. For anything else, the user is asked, or `claude -p` refuses.

Tunde should compare where his hook is defined with where the ask rule or `PreToolUse` hook is defined. If the rule sits at a higher settings level, his hook doesn't answer for it. At the same level or a lower one, it does.